**Q: Our working group has an Experimental MCP extension that people like. What formal reviews stand between us and calling it Beta, and later Stable? Is one approval enough for both?**

One is not enough; there are two separate gates. SEP-3392 (Extension Lifecycle, created 2026-09-25) says that a Model Context Protocol extension enters Beta only through an Extensions Track SEP, and that proposal must include its Security Implications section. Moving on to Stable takes a second full SEP review. Stable is the stronger promise, since behavior is fixed within a protocol revision, so the second review lets Core Maintainers weigh evidence from Beta: real usage, independent implementations and conformance. Between the gates, iteration inside Beta needs Extension Maintainer approval only.